`compute_max_api_fit(native_w, native_h)`, from Anthropic's May 13, 2026 article "Best practices for computer and browser use with Claude," returns the largest screenshot resolution that fits the API's image limits while preserving aspect ratio. It derives a height from the pixel budget as `sqrt(MAX_PIXELS / aspect)`, caps the longer edge at `MAX_LONG_EDGE`, and keeps the result from exceeding the native width or height. `MAX_PIXELS` and `MAX_LONG_EDGE` are the model's total-pixel and long-edge limits.

```python
def compute_max_api_fit(native_w: int, native_h: int) -> tuple[int, int]:
    """Compute the largest resolution that fits API limits while preserving aspect ratio."""
    aspect = native_w / native_h
    h_from_pixels = math.sqrt(MAX_PIXELS / aspect)
    w_from_pixels = h_from_pixels * aspect

    if native_w >= native_h:
        w = min(w_from_pixels, MAX_LONG_EDGE)
        h = w / aspect
    else:
        h = min(h_from_pixels, MAX_LONG_EDGE)
        w = h * aspect

    w = min(w, native_w)
    h = min(h, native_h)
    return int(w), int(h)
```